# Design Note: Workspace Settings That Cannot Be Undone

A provisioning tool built on the Claude API's Create Workspace endpoint (`POST /v1/organizations/workspaces`) should ask for confirmation before setting three fields of the `BetaWorkspace` object, because they stay fixed.

**Storage region.** Within `data_residency`, `workspace_geo` names the geographic region for workspace data storage. Its value is `"us"`, and it cannot change after creation. The object's two other members concern inference: `allowed_inference_geos` is `"unrestricted"` (all geos) or an array of `"global"` and `"us"` values, and `default_inference_geo` is the `"global"` or `"us"` value used for requests that omit the parameter.

**Encryption key.** `external_key_id`, a string or null, points to a customer-managed encryption key (CMEK) configuration. Such configurations are created with the External Keys API, the organization needs CMEK enabled, and once the field is set, data stored for the Workspace is encrypted with that key. The field can be written once. Neither detaching nor replacing the key is possible, so the tool's rotation procedure should rotate the underlying key on the cloud KMS and expect the same `external_key_id` afterward.

Claude Platform on AWS adds constraints worth checking up front. There the value for an AWS KMS key is its ARN, and the organization's own key has to be single-Region and share the Workspace's Region. A key from outside the Workspace's AWS account needs a two-step flow, since only an update to an active Workspace can attach it.

**User profile.** `user_profile_id` is null for a Workspace without a profile. Once a profile is attached, it can't be replaced or removed, and each inference request through the Workspace must name that profile.